Data loss prevention (DLP) enforcement and eDiscovery (electronic discovery) exports both call for a record of what happened in a conversation. For a session in a Claude app or agent such as Cowork or Claude Code, that record is the ordered series of prompts, responses, tool calls and tool results, known as the transcript. Reviewers obtain it from the Compliance API's session endpoints, which are limited to Claude Enterprise organizations and cover some products in beta.